While tidying old onboarding notes, Kwame finds an instruction telling new hires to add `[1m]` to the Opus 4.7 model ID. Nobody on the team remembers why it is there.

The note reflects older behavior of Claude Code on Google Cloud's Agent Platform (formerly Vertex AI). Before v2.1.287, the Fable models and Opus 4.7 and later ran with a 200K token context window by default, and they reached the 1M window through the `[1m]` suffix. From v2.1.287 on, those models use the 1M window by default and need no suffix.

Kwame can drop the instruction for anyone on v2.1.287 or later and keep it for machines on earlier versions. He should leave any such guidance for Opus 4.6 and Sonnet 4.6 in place, since those two still get 1M only through their `[1m]` variant.